**Custom roles** must be a member's setting for an assigned role to affect Claude Enterprise Inference hooks, and this holds in both scoping modes. Under **Everyone except excluded roles**, someone set to **User** or **Owner** who also holds an excluded role is still inspected by the AI security server. Under **Only selected roles**, someone set to **User** or **Owner** who holds a selected role is not inspected.